**Encryption key configured.** and **The encryption key couldn't be added.** are the two outcomes of adding a customer-managed encryption key (CMEK) on Claude Enterprise. The first confirms that the Google Cloud KMS key was added. Click **Done**, and tell your users which features changed. The key protects data written from then on. The second message means that you need to find the cause and retry.